A freelance web developer, Tomasz, asked Claude to restyle a client's checkout page. One of the parallel sessions targeted the wrong stylesheet from the start and has already opened a pull request. He wants that piece of work stopped or corrected.

This is a thread in Claude Code Projects, a public beta feature in which Claude starts one session per task from a single project conversation. Tomasz opens the thread from the **Threads** tab and picks one of two options. He can mark it resolved from the thread's menu, or he can write to it and say what it should do instead.

Neither choice cleans up GitHub. The thread's branch and its pull request remain there until Tomasz deletes them himself, so he should remove them if he doesn't want the mistaken work left in the repository.